**Fewer restarts and clearer hook failures**

Diagnosing a failed hook in Claude Code stopped requiring `--debug` once version 2.1.98 put the first line of stderr into the hook error shown in the transcript. That release also removed a restart from the plugin workflow: skills supplied by a plugin can be loaded by running `/reload-plugins`.